**Questions and answers: what broke at Anthropic, according to a Code with Claude session**

*Which session covers what broke inside Anthropic's engineering work?*
It is the recorded Code with Claude session about running an AI-native engineering organization. The speaker was Fiona Fung, whose title is Director of Engineering for Claude Code.

*Which three areas did Fung say had broken?*
Review, ownership and hiring are the three that the session's description lists. Fung walked through them as things that broke at Anthropic itself.

*Did the session stop at the failures?*
No. Alongside what broke, Fung went through the norms that had to be rewritten so that Anthropic could keep shipping.

*Does the session blame the coding tool?*
Its description argues the opposite. The claim is that an organization's processes are the hard part, and the tool is not.

*Under what condition does that claim apply?*
The description ties it to a change in scale. It applies when agentic coding (writing software with AI agents doing coding work) goes "from individual tool to org-wide default." The claim is about adoption by an entire organization, as distinct from use by a single person.

*Where can the session be watched?*
A recording is offered on the session's page on claude.com.